Fast mode is not currently available on Claude Platform on AWS, and it isn't the only gap relative to the first-party Claude API. OpenAI-compatible API endpoints are absent, as are two beta features, linked billing and workload authorization grants. MCP tunnels are unavailable too, which means the platform supports only those MCP servers that are exposed over the public internet.